**Q: My session runs in a linked worktree and I've turned worktree isolation off. Does that let a forked copy come in and touch my worktree?**

The isolation setting doesn't change this instruction. When Claude Code's `/fork` copies your conversation into a background session and moves that copy out of your worktree, the copy is told never to edit that worktree, run commands in it, or enter it, whatever the isolation setting is.

The rule covers only a copy that was moved out, which you can recognize by a confirmation ending in `runs in the origin tree`. A session launched inside a worktree of a bare-repository layout is different: its copy stays where it is, and the confirmation ends with `edits this checkout`.